**Q: Everyone says the Azure CLI is optional for Claude in Microsoft Foundry. Can I leave it off the machine that runs my Ruby app with Entra ID?**

Not if you use Anthropic's example token provider for Ruby. The Azure CLI is optional as a general prerequisite, but this case needs it.

In Ruby, you add the SDK like this:

```bash
bundle add anthropic
```

To authenticate with Microsoft Entra ID, you pass the client a token provider, which is the piece that supplies tokens for your requests. The example provider that Anthropic gives for Microsoft Entra authentication obtains its tokens from the Azure CLI, so the CLI has to be installed wherever that provider runs. Installation steps are at https://learn.microsoft.com/en-us/cli/azure/install-azure-cli.